Treat `next_page` as temporary state when polling the Safety Cases API, which Anthropic offers in beta within the Compliance API. This pagination value, sent back as `page`, works only within one list result. If the filters or the order differ, the API refuses it with a 400 error. A polling job shouldn't carry it between runs. For Safety Cases, the value to store between runs is the largest `updated_at` read.